The scope setting on the managed server entry controlled how much the built-in Microsoft 365 connector could read in Claude Desktop third-party (3P) deployments. When the connector was added in v1.12603.1 (2026-06-11), it requested read-only access by default. Administrators who wanted Claude to see more could use the scope setting to grant additional read scopes, with Teams channel messages and meeting transcripts as examples.